Picture a self-hosted Claude Managed Agents server on the `anthropic` provider, with a gateway in `ANTHROPIC_BASE_URL` that doesn't serve the model list. Saving an agent that names a model newer than the server's release fails with `model is not supported`. A `bedrock` server that can't read its list fails the same way. Under both providers there is a way to use the model without the list: add a model entry for it, with `effort_default` set.